**How do I write the Python function that pulls an identity token from the Idira SWA Agent for the Claude API?**

Use the third-party `spiffe` package, installed with `pip install spiffe`. Its `JwtSource` connects to the Secure Workload Access (SWA) Agent socket named in the `SPIFFE_ENDPOINT_SOCKET` environment variable. Your function requests a JWT-SVID, the short-lived token carrying the workload's SPIFFE ID, for the Anthropic audience and returns the token string:

```python
from spiffe import JwtSource

jwt_source = JwtSource()


def fetch_jwt_svid() -> str:
    return jwt_source.fetch_svid(audience={"https://api.anthropic.com"}).token
```

Note the braces: `audience` takes a set of strings. This function is the token provider for Workload Identity Federation. Pass it to the Anthropic Python SDK as the `identity_token_provider` argument of `WorkloadIdentityCredentials`.